Checking which sign-ins exist, reading what one of them holds, and correcting a stored setting are three jobs that come up once the `ant` CLI for the Claude API has more than one profile (a named sign-in tied to an organization and workspace). All three act directly on profile state, and the CLI handles them with its `ant profile` subcommands: `ant profile list` for the overview, `ant profile get` for inspection and `ant profile set` for edits.

```bash
ant profile list
ant profile get --profile work
```